An export link emailed because a personal Claude account closed works differently from an ordinary data export link: the export behind it can't be repeated. If the link has expired or won't open, the user should contact Support soon. Timing matters because the export can't be sent again after the account's data is deleted. In some cases an owner of the user's organization may need to reach out on their behalf.